**Q: Claude answered questions about our repo in one Slack channel but not in another. Isn't repo access workspace-wide? And who's allowed to ask?**

Repository access in Claude Tag is set per channel. An admin grants a GitHub repository to the Slack channels that need it, and questions about that code work only in those channels. If a second channel can't get answers, an admin needs to grant the repository to that channel as well. As for who can ask, the default is anyone in a channel that has the grant. An admin who wants a smaller group can restrict who is able to use Claude.